`maxTokens`, `processingStatus`, `stopReason` and `customID` are the camelCase names that the Claude PHP SDK uses around message batches (groups of Claude API requests submitted together). Each lives in a different place: `maxTokens` in a request's `params`, `processingStatus` on the batch, `stopReason` on a result's message, and `customID` on a result entry. The last one capitalizes both letters of `ID`.

```php
['model' => 'claude-opus-5-6', 'maxTokens' => 1024, 'messages' => [...]];  // params
$client->messages->batches->retrieve($batch->id)->processingStatus;
$entry->result->message->stopReason;
$entry->customID;
```